The ICD-10-CM Coding Skill handles diagnosis codes within the Claude for Healthcare plugin, and its README describes additions meant to join it. Further code-system skills, for procedure coding and for drug/supply coding, and a coding-audit workflow will slot in alongside the skill as they are built.